**When a one-sided record is not harmless**

A production work order may show no output while a lot, inspection rows or a nonconformance report (NCR) cites it. That evidence of activity means the record cannot be left as nothing wrong. It keeps its Class 6 (one-sided) label, but every consumer of the dataset handles it as an exception, and a field identifies the conflicting source and record. Maintenance or downtime logged on a machine without production is not such evidence. The field is `contradicted_by`, set by the Claude for Manufacturing plugin's `data-consolidate` skill.